**Q: Can Claude's Compliance API tell me when skills in Claude.ai were toggled for our organization? Same question for the setting about using the Claude API inside artifacts.**

Both changes are recorded, each under its own update type. Request `GET /v1/compliance/activities`, find the `claude_organization_settings_updated` activities, and read their `updates` arrays. An entry of type `skills_enabled` records a change to the Claude.ai skills setting. An entry of type `claude_api_in_artifacts_enabled` records a change to the Claude API in Artifacts setting.

For either type, `current_value` is the state after the change and `previous_value` is the state before it. They are optional booleans and may be null:

```json
{"type": "skills_enabled", "current_value": true, "previous_value": false}
```